Oskar is a freelance web developer with personal preferences saved in one place and client project instructions in another. Whenever he wants to edit either, he searches his disk by filename and hopes he opens the copy that Claude Code uses.

Claude Code has a command that removes the search. Running `/memory` in a session shows the locations of memory files across the user and project scopes, and offers to open each one in his editor.

```
/memory
```

The same command does two further jobs. It gives access to saved memories, and it holds the toggle for auto memory. Oskar can pair it with `/context`, which shows whether memory files are present in the current context window, while `/memory` shows him where the files are located.